Claude Tag makes @Claude a member of a team's Slack channels and is available on Claude Team and Enterprise plans. Anthropic's On-Call Kit (anthropics/oncall-kit) uses it to connect to the incident channel: the team invites Claude, and an Owner attaches the read-only connections.

```
/invite @Claude
```

The kit's `TAG-SETUP.md` covers what a user can do alone versus what needs the Claude org Owner, and includes a paste-ready request message with a suggested pilot spend limit.